Citations cannot be combined with structured outputs, the Claude API feature that constrains a response to a JSON schema; a request that uses both returns a 400 error. Message prefilling is likewise incompatible with structured outputs. Web search is a different case on Claude Opus 5.6 and Claude Sonnet 5.6: it works together with structured outputs on those two models, with the limitation that the JSON they return carries no citations.